**Where Claude Code keeps account details, MCP servers and trust decisions**

Account details, MCP server configurations, state tracked per project (trust decisions, for example) and the global config keys saved through `/config` all end up in one file that Claude Code maintains on its own: `~/.claude.json`. It isn't counted among the four settings files, which are `~/.claude/settings.json`, `.claude/settings.json`, `.claude/settings.local.json` and `managed-settings.json`. Editing it by hand is unnecessary.